**A runner under the egress rule that tries to register directly**

A Claude Code self-hosted runner may attempt direct registration while the runner egress rule is in place. Start by confirming that it receives the self-hosted Agent Proxy's address, and then search for an older `claude`, which a wrapper script might be starting. Update all proxy copies before the runner's Claude Code, and examine direct-registration settings last. Opening DNS or setting `HTTPS_PROXY` is not the fix. The runner reports this problem by exiting with:

```
RegisterRunner failed: getaddrinfo EAI_AGAIN api.anthropic.com
```